**Q: What does an ad agency like TRY do with Claude on the creative side? Strategy, copy, both?**

Both. Anthropic's case study on TRY, the Norwegian communications group using Claude Enterprise, describes two creative areas. In creative strategy and development, TRY treats Claude as a "strategic AI sparring partner" for developing client strategy. It also uses Claude to enhance creative briefs, to test and refine concepts, and for market and competitive analysis. In content development, TRY applies Claude to content strategy, to adapting content for multiple channels, to media analysis and trend identification, and to generating a tone of voice and keeping it consistent.